Anthropic's November 19, 2025 article on creating Skills recommends single-purpose skills when discussing the right granularity for descriptions. Skills are custom instructions that extend Claude's capabilities for specific tasks or domains. The article offers "SEO optimization for blog posts" as a well-sized example, focused enough for specific instructions yet broad enough for reuse. It rates "Content marketing helper" as too broad and "Add meta descriptions" as too narrow.